**Ending a service account's workspace membership: argument order**

Taking a service account out of a workspace means a DELETE on `/v1/organizations/service_accounts/{service_account_id}/workspaces/{workspace_id}`, whose result is a `WorkspaceRemoveResponse`. The URL holds two IDs, and the one that the Anthropic TypeScript SDK wants as the leading argument is the workspace ID, not the service account ID used for listing or adding memberships. The beta call for this is `client.beta.organization.serviceAccounts.workspaces.remove`.

```ts
// client: SDK client; params: request parameters
client.beta.organization.serviceAccounts.workspaces.remove(workspaceID, { ...params }); // -> WorkspaceRemoveResponse
```